**What the Claude Code Analytics API is for**

The Claude Code Analytics API is part of the Admin API. It returns daily aggregated usage metrics for Claude Code users in a Claude Console organization, and it is built for reporting work:

- Executive dashboards that show how Claude Code affects development velocity.
- Productivity tracking for individuals and teams over time.
- Spend monitoring, with costs allocated by team or project.
- Adoption monitoring, which identifies the teams and users getting the most value from Claude Code.
- ROI justification, using concrete numbers to support wider internal adoption.

A further use is tool comparison. An organization that also runs Copilot or Cursor can export its Claude Code metrics and set them beside figures for those other AI coding tools.

Two properties make long-running reports practical. Calls to the API cost nothing, so pulling data for many days adds no API charge. Historical data is also retained and stays reachable through the API, and no deletion period is specified for it, so a trend report can go back and request earlier days.

The data is summarized by day, which limits what the API can do. It cannot deliver real-time metrics. A team that wants to watch activity as it happens, define custom metrics or set up alerting should consider Claude Code's OpenTelemetry integration. A monthly velocity report is a job for the Claude Code Analytics API, while a live monitor is a job for OpenTelemetry.